Suppose an organization on Claude Enterprise tells members through its own system whether their request for a higher spend limit was granted. Anthropic sends an email about each approval or denial unless told otherwise, so the member would hear the news twice. The Spend Limits API lets the caller turn that email off when calling `POST /v1/organizations/spend_limit_increase_requests/{id}/approve` or `POST /v1/organizations/spend_limit_increase_requests/{id}/deny`. The setting to pass is `suppress_notification: true`.